**Q: My Claude Code plugin pins its dependency to `~2.1.0`, but my working copy of that dependency has no version number yet. Must I add one before loading it with `--plugin-dir`? The entry also names a marketplace, if that matters.**

You can leave the version out. Claude Code doesn't check a version constraint against a copy loaded through `--plugin-dir`, so that copy's `plugin.json` needs no `version` field, whatever range your plugin declares.

The marketplace detail depends on your Claude Code release. Take an entry like this:

```json
{ "name": "audit-logger", "marketplace": "your-shared-marketplace" }
```

On Claude Code v2.1.242 or later, an entry that names a marketplace also matches the local copy, so loading `audit-logger` from disk satisfies it.